**My comparison script loops over several Claude models through the OpenAI SDK, and I want all of them to reason before answering. Can one request shape cover them?**

You need two branches. Thinking, Claude's reasoning before its reply, is switched on differently by model in the OpenAI SDK compatibility layer. Claude 5 and later models and Claude Mythos Preview have it on by default, so leave the `thinking` field out for them. Every other model needs `thinking` set to `{"type": "enabled", "budget_tokens": N}`. `N` has a floor of 1,024 and must stay below the output cap you set, whether that is `max_tokens` or `max_completion_tokens`. So `claude-opus-5-6` gets no `thinking` field, while `claude-sonnet-4-6` with `max_tokens` at 4000 could use a budget of 2000.